**What is `BetaRefusalFallbackInterceptor` for? I noticed it in the Claude Java SDK and I already use `.fallbacksDefault()`.**

It is the client-side version of refusal fallbacks, meant for providers that lack server-side fallback support. Refusal fallbacks are opt-in on the Claude API, and without them a refused request simply stops.

Your `.fallbacksDefault()` call is the server-side route: it sets the `fallbacks` parameter on the beta `MessageCreateParams.builder()`, paired with `.addBeta(AnthropicBeta.SERVER_SIDE_FALLBACK_2026_07_01)`. New `claude-fable-5-2` code should include that parameter by default. The interceptor becomes relevant when you reach Claude through a provider where the server-side feature is unavailable, because it supplies the fallbacks from your client. For usage, see `anthropic-java-example/src/main/java/com/anthropic/example/FallbacksExample.java` in the Java SDK repository.